`k12-lesson-plan-creation` is an agent skill in Anthropic's GitHub repository anthropics/k12-teacher-skills, one of four skills included with Claude for Teachers. It creates three things: a teacher-ready, standards-aligned lesson plan, materials for students to use, and an observation template for the teacher. The skill is meant for K-12 teachers who need a lesson built from scratch, and it covers four subjects: math, ELA (English language arts), science and social studies.